`https://www.googleapis.com/auth/claude.api` is one of only three Google scopes requested by the Claude Console of Claude Models on Google Cloud (Anthropic managed). The other two are `openid` and `email`, the latter also written `https://www.googleapis.com/auth/userinfo.email`. Under the **Specific Google data** option in the Google Admin console, the app can request only the scopes the administrator specifies, so the administrator has to specify all three.